A model name, a token maximum and one user message make up the minimal non-beta Claude API request in C#. The Anthropic C# SDK accepts the model as an ordinary string, and the message list can be written in square-bracket collection syntax with text as the content. These values are the `Model`, `MaxTokens` and `Messages` properties of `MessageCreateParams`, and the populated object is handed to `await client.Messages.Create(...)`.

```csharp
using Anthropic;
using Anthropic.Models.Messages;

AnthropicClient client = new();

var parameters = new MessageCreateParams
{
    Model = "claude-opus-5-6",
    MaxTokens = 1024,
    Messages = [ new UserMessageParam { Content = "Hello, Claude" } ],
};
var message = await client.Messages.Create(parameters);
```